Working spreadsheets for financial analyses, rather than a model built from scratch by hand, are what an analyst receives after giving Claude two things: access to the firm's data platforms and the deal being evaluated. For instance, an investor weighing a $75M growth equity stake in a healthcare SaaS company can link their data providers, describe the deal terms, and get back an Excel model with functioning formulas. This is the workflow for building financial models with Claude.